Which permission exposes the prompt and the response of a flagged message in the Safety Cases API on Claude Platform on AWS? It is not the one for `GET /v1/compliance/review/cases` and `GET /v1/compliance/review/cases/{id}`, which is `RevealAccountComplianceReviewCases`. Nor is it the one for `GET /v1/compliance/review/notices`, which is `RevealAccountComplianceReviewNotices`. Content of messages flagged by automated safety monitoring is readable only under the IAM action for `GET /v1/compliance/review/items/{id}`, named `RevealAccountComplianceReviewItem`.